A chat session that refreshes its summary in the background has to know which messages the summary already covers and how much the conversation has grown since the last refresh. In the Claude Cookbook's instant compaction example (Python, Anthropic SDK), the `InstantCompactingChatSession` class answers the first question with `last_summarized_index`, the position of the final message folded into the session memory. It answers the second with `tokens_at_last_update`, subtracting it from the current total and comparing the result with the update threshold:

```python
tokens_since = self.current_context_window_tokens - self.tokens_at_last_update
return tokens_since >= self.min_tokens_between_updates
```